**Testing the grader before trusting it**

An eval for a Claude-powered application has three parts: a set of input examples, a way to run the app on each input, and a way to grade each output. For open-ended output, the grading is often done by a judge model that reads a rubric, meaning a list of criteria the output should meet. That rubric is an instrument, and it needs calibrating before its scores can support a deploy decision.

Two kinds of error are possible. The first is factual. A rubric is generated text, as prone to hallucination as any other, so a criterion such as "the API returns field X" may simply be false. Any criterion that asserts something checkable should be verified against documentation or code before it is built into the grader.

The second kind cannot be found by rereading. Criteria that seem sensible in the abstract may, in practice, give high marks to the wrong behavior. The only way to detect this is to grade a handful of cases, five for example, and look at each grade beside the output that earned it.

The person who owns the app then reviews those pilot cases and answers three questions:

1. Would you have scored any of these differently?
2. Is there something you care about that this isn't measuring?
3. Is it penalizing something you don't actually mind?

The bar for the first question is strict. One disputed score out of the whole pilot means the rubric is not ready. The author revises it, grades a fresh batch and shows that batch, and the cycle repeats until the owner's judgment and the grader's agree. The final version then needs an explicit yes from the owner.